**Using `document_index` as a list position in Python**

`document_index` in a Claude API citation is a 0-based position among all document content blocks in the request, counted across every message. Collecting those blocks into one flat list lets the value be used directly. This Python code assumes `messages` is the list sent to the Messages API, with each `content` given as a list of block dictionaries, and `citation` is one citation dictionary:

```python
documents = [
    block
    for message in messages
    for block in message["content"]
    if block["type"] == "document"
]
cited_document = documents[citation["document_index"]]
```